Defining tools for Claude in C# begins with knowing whether the call is beta. On a non-beta call, the Anthropic C# SDK keeps the tool definition classes in `Anthropic.Models.Messages`, next to the non-beta `ToolUseBlock` and `ToolResultBlockParam` types, and their names follow the pattern `Tool*`. On a beta call, the definitions come from `Anthropic.Models.Beta.Messages`, where the pattern is `BetaTool*`.

```csharp
// Non-beta call through client.Messages.*: Tool* definitions
using Anthropic.Models.Messages;

// Beta call through client.Beta.Messages.*: BetaTool* definitions
// using Anthropic.Models.Beta.Messages;
```